**Q: So Claude for Foundation Models is basically the Swift SDK for the Messages API?**

That's a mistaken reading of its scope. The beta Swift package is not a general-purpose Messages API client. What it exposes publicly is the provider conformance for Apple's Foundation Models framework, along with the types that configure that provider and report on it. Examples are `ClaudeLanguageModel`, `ClaudeModel`, `AuthMode`, `ClaudeServerTool` and `ClaudeServerToolActivity`. You reach Claude by handing a `ClaudeLanguageModel` to Apple's `LanguageModelSession` and using the session's own API. When you need direct access to the Messages API, Anthropic's Client SDKs provide it in other languages.